The Claude Code Analytics API returns an organization's Claude Code metrics for one day per request. This cURL call asks for September 8, 2025, with 20 records per page. It sends the `anthropic-version` header and an Admin API key stored in `ANTHROPIC_ADMIN_KEY`:

```bash
curl "https://api.anthropic.com/v1/organizations/usage_report/claude_code?starting_at=2025-09-08&limit=20" \
  -H "anthropic-version: 2026-10-21" \
  -H "x-api-key: $ANTHROPIC_ADMIN_KEY"
```